A corrective action record and a supplier signal are meant for different audiences, even when the same run generates both. The Claude for Manufacturing plugin keeps them apart instead of combining them as two parts of a single page: the record goes to the Quality command-center page and the signal goes to the Supply Chain page. The chain that yields this pair of separate artifacts from a single run is Chain 5.